**Reading `amount` on Claude Compliance API spend limit activities**

*Q: I pulled an `extra_usage_spend_limit_updated` event from the Claude Compliance API and `amount` says 25000. Did one of our admins really raise a limit by twenty-five thousand dollars?*

No, for two reasons. In `GET /v1/compliance/activities`, `amount` is expressed in minor units (e.g. cents), so 25000 in cents is $250. It is also the new monthly credit limit itself, not the size of the increase. On `extra_usage_spend_limit_created`, `amount` is likewise the monthly credit limit in minor units.

Both activity types also have an `is_enabled` boolean; on the created event it tells you whether the spend limit is enabled. `amount` and `is_enabled` are optional and can be null, so handle records that lack them.